To keep log volume down, a fitness-coaching app records only the status code of a failed agent call and throws the response body away. Now a server-side failure keeps recurring, and the developer wants Anthropic to look into it but has only a column of 500s to show.

The discarded body held the detail that matters. In Claude Managed Agents (beta), HTTP 500 carries the error type `api_error`, meaning an internal server error occurred, and the JSON error body includes a top-level `request_id` with a value such as `req_011CRv1W3XQ8XpFikNYG7RnE`. That ID should be included whenever an issue is reported to Anthropic, because it lets Anthropic trace the request end-to-end. The app's logger needs one more field: it parses the error body, stores `request_id` beside the status, and the developer quotes it in the report.